CITE-seq data brings a protein matrix alongside the RNA, and the two are kept apart in the AnnData object: RNA in `adata.X`, protein counts as a numpy array in `adata.obsm["protein_expression"]`. Registering both for an scvi-tools model takes the call below, which the data preparation reference in the scvi-tools skill of Anthropic's Bio-Research plugin gives for totalVI.

```python
scvi.model.TOTALVI.setup_anndata(adata, layer="counts", batch_key="batch", protein_expression_obsm_key="protein_expression")
```